A married couple cannot agree on how large a gain they are willing to realize in order to change investment strategies. One favors a small amount and the other would accept more. Their advisor, Tomasz, wants to see several possibilities before he recommends one.

The Claude marketplace listing for the J.P. Morgan Asset Management (55ip) connector names this as a suggested use: comparing different tax-budget scenarios. An advisor reviews multiple potential scenarios to understand how different estimated realized capital-gain levels could affect a proposed transition, meaning the move of existing holdings into a new strategy. The listing says 55ip's ActiveTax Technology® bases such comparisons on the client's investment and tax-budget preferences.

Tomasz, who qualifies as an existing 55ip client, can review a scenario near each spouse's preference. He tells the couple that the gain levels are estimates and that the scenarios are potential ones.